Setup token revocation is the credential cleanup at the end of switching a Claude Enterprise MCP tunnel to a certificate authority (CA) that setup added. An Owner (Owner or Primary Owner) revokes, under **Setup tokens** on the tunnel's page in claude.ai, each setup token that you got for this install, skipping any that is already revoked. A Helm install has one more task, which is deleting any `tunnel-setup` Secret:

```bash
kubectl -n mcp-tunnel delete secret tunnel-setup --ignore-not-found
```